**Q: Do I have to pick a specific block and mark it by hand to use prompt caching in a Message Batch request?**

Not if the last cacheable block is the one you want marked. The `params` object of a request sent to `POST /v1/messages/batches` accepts a top-level `cache_control` parameter, set beside fields like `model` and `messages`. When you supply it, the API automatically applies a cache_control marker to the last cacheable block in that request.

The parameter is optional and takes a `CacheControlEphemeral` value or null. It belongs to an individual request's `params`, so set it in each request of the Message Batch where you want the automatic marker.